**I'm new to hooks. Claude just says a tool call was refused. How do I tell whether my hook rejected it on purpose?**

Ask Claude for the error text. In Code Mode, the experimental Claude Code feature in which Claude writes JavaScript that makes tool calls, two errors show that your `PreToolUse` hook gave no decision at all: `the hook did not finish` and `the hook failed`. Neither one is a deliberate rejection by the hook. The first means the hook timed out or an agent hook ended without deciding. The second means the hook failed on a call from code, for example because it couldn't start. You see that second error on versions before v2.1.329, and on later versions it can appear after you turn off feature-flag fetching during a session.